# Decision guide: which Claude Code signal tells my tooling what it needs?

Scripts and applications can observe Claude Code through several channels: hooks (logic that runs on named events), the statusline JSON that external scripts read, OTel (OpenTelemetry) data, and the SDK. February 2026 releases added a signal to each channel.

| You want to know | Use | Added in |
|---|---|---|
| What the assistant said last | `last_assistant_message` in Stop and SubagentStop hook inputs | 2.1.47 (February 18, 2026) |
| Events in a multi-agent workflow | `TeammateIdle` and `TaskCompleted` hook events | 2.1.33 (February 6, 2026) |
| Which directories `/add-dir` brought in | `added_dirs` in the `workspace` section of the statusline JSON | 2.1.47 (February 18, 2026) |
| Fast mode activity | `speed` attribute on OTel events and trace spans | 2.1.41 (February 13, 2026) |
| Rate limit status | `SDKRateLimitInfo` and `SDKRateLimitEvent` SDK types | 2.1.45 (February 17, 2026) |

**Prefer the hook field to transcript parsing.** If a Stop or SubagentStop hook needs only the final assistant response text, `last_assistant_message` hands it over directly, and no transcript file has to be opened.

**Choose the SDK types for an application built on the SDK.** They let consumers receive rate limit status updates that cover utilization, reset times and overage information.

**Choose the OTel attribute for fast mode.** Fast mode became available for Opus 4.6 in 2.1.36 (February 7, 2026), and the `speed` attribute followed six days later to make it visible in events and spans.

**Choose the statusline field for external scripts.** The purpose of `added_dirs` was to expose added directories to scripts outside Claude Code.